Either the work brings in Claude's API reference material, or the developer asks for it by name. In the first case, something in the code or the request causes automatic activation, for example asking Claude to optimize something built with an Anthropic SDK. In the second, the developer types `/claude-api`, alone or followed by a subcommand such as `migrate` or by plain prose. These are the two ways to activate the `claude-api` Agent Skill, and the typed command works wherever the skill is installed.